**Can I just ask for 500 sessions in one request?**

Not in a single call. On List Sessions (`GET /v1/sessions`, in the Claude API's Managed Agents beta), the `limit` query parameter sets the maximum number of results to return, and the highest value it allows is 100. It is an optional int32 number.

```bash
curl "https://api.anthropic.com/v1/sessions?limit=100" \
    -H 'anthropic-version: 2026-10-21' \
    -H 'anthropic-beta: managed-agents-2026-04-01' \
    -H "Authorization: Bearer $ANTHROPIC_API_KEY"
```

To collect more than 100 sessions, paginate: take the `next_page` cursor from each response, pass it as the `page` parameter of the next request, and stop once `next_page` is null.